**`interception-ca.crt` and `serving-ca.crt` on a runner VM**

`interception-ca.crt` and `serving-ca.crt` are the two certificate authority (CA) files that a Claude Code self-hosted runner VM needs in order to trust the self-hosted Agent Proxy (public beta). On Debian or Ubuntu on x86-64, copy them from the folder that contains them:

```bash
sudo install -D -m 644 -t /usr/local/share/ca-certificates/agent-proxy interception-ca.crt serving-ca.crt
```

Next, as root, run the commands from the `RUN` line that adds the Agent Proxy CAs to the runner image. That step creates `/etc/ssl/agent-proxy-cas.pem`.